**Question from a cautious reviewer:** A pull request creates a Claude Tag Bundle credential with hosts but no path restriction. I read that as "no paths allowed until someone adds them." Is it that safe default?

**Answer:** The default runs the other way. When `path_prefixes` is omitted, the credential is given to every path on the listed hosts. To narrow it, ask the author to add `path_prefixes`, an optional list of strings naming the paths that get the credential. Hosts work differently: `allowed_hosts`, also a list of strings, is required on every new credential and names the hosts that receive it. So hosts always have to be stated, while paths are unrestricted unless you restrict them. These fields belong to the Claude Tag API, a beta limited to Claude Enterprise organizations.